**Which Claude capabilities mattered for Bito's requirements?**

Anthropic's case study on Bito named three. The first was reasoning, which gives Bito Wingman, the company's coding agent, its agentic capabilities. Context management came second, for navigating large codebases and files that are interconnected. The third was an approach to data protection that, as the case study put it, ensures no customer code is stored and no customer code is used for training models. The case study presented these three together as the reason Claude matched what Bito needed for its developer tools.